When a Claude Desktop problem persists after you have tried the troubleshooting steps for the Code tab, the part of the app that hosts Claude Code, there are two ways to reach support. You can visit https://support.claude.com/, the Claude support center, directly. You can also start from inside the desktop app by opening the Help menu and choosing Get Support.